**The Granola Plugin for Claude: An Overview**

Granola is described in its Claude Marketplace listing (claude.com/marketplace/plugins/granola) as "the AI notepad for meetings." The listing offers a plugin that can be added to Claude, after which a user can ask Claude about their meeting notes, transcripts and meeting context.

The meeting context that the plugin passes to Claude has three parts: the user's notes, the AI summaries of their meetings, and full transcripts. A plan condition applies to part of this material, because transcripts and full meeting history need a Granola Business or Enterprise plan.

Visual material is a fourth kind of content, and it depends on a Granola feature called Snapshots. When Snapshots is turned on, Claude can also see the slides, charts and designs that were shared in the user's meetings.

According to the listing, a question does not have to be confined to one meeting. The user can ask across their meetings, and Claude finds the answer and cites the meetings that it came from.

One boundary governs all of this. Claude sees only the notes that the user can already access in Granola, so a note that is closed to the user in Granola is also out of Claude's view through the plugin.